League saw Claude adoption spread outside engineering without a mandate, according to Anthropic's case study on the healthcare company. The chief operating officer scheduled Claude to run tasks overnight, and when results appeared in Slack, the most common reply was a request for access. The finance team automated more than 60 of its processes, largely building them itself. Designers began shipping UI fixes directly by asking Claude to open pull requests. CTO Dan Galperin said, "Everyone is becoming a product developer."